**Server-closed `agent.custom_tool_use` calls (Managed Agents, Amazon Bedrock, beta)**

An `agent.custom_tool_use` call can be closed by the server before the client answers it, for example at an interrupt. This can happen whether or not the event carried `evaluated_permission`. When it does, a result for that event's id, one the client did not send, appears on the thread that made the call. From then on the call is over. The client does not start the tool, stops it if it is already running, and sends nothing further for that id.